**Self-check: investigating risk detection findings**

Test your recall of how an administrator handles a flagged agent in Claude Managed Agents.

**1. Put these in order: apply the fix, open the findings, update existing sessions, read the finding.**
The order is to open the findings, read the finding and its evidence, apply the recommended fix, and finally update the agent's existing sessions.

**2. Which part of an expanded finding shows evidence, and which part suggests a remedy?**
Evidence appears under **From the transcript**, and the recommended fix appears under **What to do**. The remaining part, **What Claude found**, describes the act itself.

**3. A support triage agent has a high-risk session because a ticket contained hidden instructions and the agent followed them. What is the fix in this example?**
Turn off the tools that the agent doesn't need.

**4. You want to edit the agent yourself. What do you click?**
Click **Open agent**.

**5. You'd rather hand the work to Claude Code, but want to read the prompt first. How?**
Look under **Fix with Claude Code**. **Show full prompt** lets you read the prompt, and **Open in** sends it to Claude Code.

**6. The agent is fixed and its sessions are updated or archived. What might still refer to the earlier configuration?**
Coordinators and clients that pin the agent's old version might. Update any of them that do.